Which number comes first, the hour or the minute? The maintainer of an open-source charting library wants an agent to summarize new issues every evening at eight and can't remember how to write the timing string.

Scheduled deployments, a beta part of Claude Managed Agents that starts agent sessions on a recurring schedule, use standard POSIX cron. The five fields run in the order `minute hour day-of-month month day-of-week`. Eight in the evening every day is therefore minute 0 of hour 20, with the other fields left open. In the Python SDK, this is the `schedule` argument of `client.beta.deployments.create`:

```python
schedule={
    "type": "cron",
    "expression": "0 20 * * *",
    "timezone": "America/New_York",
}
```

The finest granularity supported is one minute. The maintainer doesn't have to trust memory either, because the Claude Console can generate and validate these cron expressions.